**Which Claude API endpoint do I call to use the memory tool?**

Call `/v1/messages` with the `memory` tool. The memory tool is used through Claude's Messages API, where its status is Available.

The tool lets Claude store and retrieve information across conversations in a directory of files under `/memories`. It works client-side within a Messages API exchange: Claude requests a file operation, such as creating, reading, updating or deleting a file, and your application runs it against storage you control. Your code then returns the outcome to Claude in a `tool_result` block.